**One team needs a different connection**

An endpoint engineer has rolled out Claude Desktop across her department with a single configuration profile for Claude for Government. Now a six-person evaluation team needs a different connection, and they can't enter it themselves, because the profile makes the app's configuration window read-only.

She has two options:

- **Scope a different profile** to that team's devices in her device management system.
- **Leave those devices without a profile** and set them up through the single-machine path, in which an administrator installs the app on each device and enters the bootstrap address (where the app reaches Claude for Government) in the built-in configuration window. On a device set up this way, the user can still sign in to claude.ai.

The team's devices already carry the fleet profile, so the second option starts with removing it. Removing the profile returns a device to local control.